**Q: When I download a Managed Agents session's output files in C#, I build the local path from `file.Filename`. A reviewer flagged it. What's the problem?**

Your code didn't pick that name. For files in a Claude Managed Agents session (beta), `file.Filename` was chosen by the agent or by whoever uploaded the file, so using it in a path lets outside input decide what you write on disk. Save under `file.ID`, and print the filename alongside it if you want a readable mapping:

```csharp
var outDir = Directory.CreateDirectory(Path.Combine("session_files", session.ID));
await using var target = File.Create(Path.Combine(outDir.FullName, file.ID));
Console.WriteLine($"{file.ID} {file.Filename}");
```

Here `file` is an item from the session's file listing, obtained with `client.Beta.Files.List`.